**Do the Console's web search settings affect Claude Managed Agents, or just the filters I put on the agent?**

Both matter. Claude Managed Agents sessions follow the organization's web search settings on the **Capabilities** page of the Claude Console. The **Allow web search** setting has applied to sessions since October 6, 2026, and the web search domain restrictions have applied since October 14, 2026.

Domain filtering is cumulative. The agent receives only the search results that are permitted by the organization's domain restrictions and also by the `allowed_domains` or `blocked_domains` list on the agent's `web_search` tool. If results from a site seem to be missing, compare the two lists, since either one can exclude it.